Someone who wants to add a skill, connect a service, and install a plugin in Claude doesn't need to visit a different menu for each one. All three kinds of customization are gathered in one view, called the unified directory. On Team and Enterprise plans, a member looking for skills or plugins published to their organization finds them in this same directory.